**Passing a record between two Python MCP tools**

To let Claude start an event with one tool and book rooms for it with another, a Python MCP (Model Context Protocol) server stores each event under a `uuid.uuid4()` string and returns that string as `event_id`. The booking tool receives the same string and appends the room to that event.

```python
import uuid

events = {}  # in memory

@mcp.tool()
def create_event(name: str) -> dict:
    """Start planning an event. Returns an event_id."""
    event_id = str(uuid.uuid4())  # make the handle
    events[event_id] = {"name": name, "rooms": []}
    return {"event_id": event_id}  # give the handle to Claude

@mcp.tool()
def add_room(event_id: str, room_id: int) -> str:
    """Book a room for an event. Needs the event_id from create_event."""
    events[event_id]["rooms"].append(room_id)  # find the event
    return f"Booked room {room_id}."
```

Here `event_id` is what the MCP specification calls a handle. Once the server is hosted, replace the in-memory dictionary with one database that all server copies share.